A junior privacy analyst, Mei, has been handed a spreadsheet of everything her company does with the personal data of people in the EU. Her manager asked her to fill in why each activity is legally allowed, and she wonders whether the answer is always that the person agreed.

Agreement is only one option. The `compliance-check` skill in Anthropic's Legal Productivity Plugin (anthropics/knowledge-work-plugins) says the GDPR (General Data Protection Regulation) requires identifying and documenting a lawful basis for each processing activity. It lists six: consent, contract, legitimate interest, legal obligation, vital interest and public task. Each row of Mei's spreadsheet needs its own identified and documented basis.

The skill names a related obligation: maintaining Article 30 records of processing activities. It also states that it gives no legal advice, so Mei's entries should go to a qualified legal professional for review.